Keeping one environment's rate limits and spend limits apart from another's, each with its own list of members, is possible within a single Claude Console organization. The same separation can be drawn along team lines. An administrator gets it by adding a workspace for each environment or team, alongside the default workspace that every Claude Console organization already has.